### The beta user profiles resource in Anthropic PHP SDK 1.18.0

The beta user profiles resource was reshaped in version 1.18.0 of the Anthropic PHP SDK, released on 2026-12-07. It stopped sending a beta value by default and took on the same fields as the generally available resource, plus `policy_attestations`. Its enrollment URL method stayed. The additions were `policy_attestations`, three eligibility list methods (list, retrieve and download), `programs`, `enforcement_status`, `enforcement_actions`, and a filter on enforcement status when listing profiles.